Whether a treatment works similarly for participants under 65 and those 65 or older is one question that a protocol can name in advance. Others split participants by sex, by race/ethnicity, by baseline disease severity, or by a disease-specific feature such as biomarker status, disease stage or prior treatment. Comparisons of this kind generate hypotheses about the consistency of the treatment effect and do not confirm them. They form the pre-specified list in section 9.4.7, Sub-Group Analyses, of Anthropic's clinical-trial-protocol skill from the life-sciences repository.